**Agent session runs for hours. How do I stop advisor spend from growing with it?**

Keep your own tally. Claude's advisor tool (beta, Messages API) has no limit spanning a conversation, and `max_uses` caps a single turn. Count calls in your client and remove the tool at your ceiling, as in this Python sketch:

```python
advisor_calls += sum(1 for b in response.content if b.type == "advisor_tool_result")
if advisor_calls >= 8:
    tools = [t for t in tools if t.get("name") != "advisor"]
```

The API keeps the old `advisor_tool_result` blocks, and the model can't call the advisor in a request without the tool. Continue sending the `advisor-tool-2026-03-01` header. Never remove the tool while an advisor call is pending. If the history contains thinking blocks, removal can cause a 400 error unless you set `thinking.block_binding.prefix_mismatch_behavior` to `"drop_block"` (beta header `thinking-binding-controls-2026-08-01`).